Troubleshooting a Claude Enterprise MCP tunnel test starts at the same place in two cases. In one, the log of the stack's proxy, `mcp-proxy`, shows a status other than `200` or `202` for the member's tool call. In the other, the log has no entry for that call at all. Finding where the request failed is the next move for both, so an absent `request completed` line is never a pass.